**Why Down then Enter answers No in some Claude Code questions**

Pressing Down and then Enter gives the answer No on certain Claude Code questions as of version 2.1.331. Those questions still open with No selected, but that release moved Yes to the top of the list. The change covers `/clear`, `/compact` or `/rewind` when used in a subagent's view, and the question for stopping auto-connect in `/ide`.